Claude Desktop's renamed-folder prompt, which on macOS 14 or later offers to keep a renamed or moved folder connected to a cloud session, is held back in two situations. It doesn't appear while the Claude Desktop window is minimized, and it doesn't appear while another folder prompt is open. Claude Desktop tries again the next time Claude needs the folder, after at least a minute has passed.